Building a coding-quiz server on the Model Context Protocol (MCP), Amara needs a player's GitHub username and a model-generated answer before she can score a round. Her first design pauses twice, once for each.

One pause is enough. In the Multi Round-Trip Requests (MRTR) pattern of the MCP 2026-07-28 specification, where the server asks for input and the client retries, a single `InputRequests` map can hold several requests of different kinds:

```json
{
  "github_login": {
    "method": "elicitation/create",
    "params": {
      "mode": "form",
      "message": "Please provide your GitHub username",
      "requestedSchema": {
        "type": "object",
        "properties": { "name": { "type": "string" } },
        "required": ["name"]
      }
    }
  },
  "capital_of_france": {
    "method": "sampling/createMessage",
    "params": {
      "messages": [
        {
          "role": "user",
          "content": { "type": "text", "text": "What is the capital of France?" }
        }
      ],
      "systemPrompt": "You are a helpful assistant.",
      "maxTokens": 100
    }
  }
}
```

The first entry asks the user through a form, and the second asks for a model message. The client answers both under the same two keys.